**The `client.messages.create` call in the simple classifier**

`client.messages.create` is the Anthropic Python SDK method that the simple classifier in the Claude Cookbook classification guide uses to send a ticket to Claude. It receives four arguments: `messages` with one user message holding the filled prompt, `stop_sequences` set to the closing category tag, `max_tokens` set to 4096, and `model` set to the constant `MODEL`, whose value selects Claude Haiku 5.5.

```python
MODEL = "claude-haiku-5-5"

response = client.messages.create(
    messages=[{"role": "user", "content": prompt}],
    stop_sequences=["</category>"],
    max_tokens=4096,
    model=MODEL,
)
```